Client-approved tool calls are the exception to what happens when the 1-hour limit interrupts a call in self-hosted Claude Managed Agents on Kubernetes or Docker Compose. Normally the interrupted call runs again from the start in the new sandbox that continues the turn. If your client approved the call, it returns an error instead. Since other calls can execute a second time, avoid commands that cause harm when they run twice.